**Decision guide: does the Shippo connector for Claude cover the job?**

Shippo is multi-carrier shipping software, and its connector for Claude is listed in the Claude marketplace. The questions below match common shipping needs to what the connector offers.

**Do you need several carriers through one integration?** Shippo links e-commerce businesses, marketplaces, and platforms to carriers around the world from one API, among them DHL, FedEx, UPS, USPS, and 40+ more.

**Is the task part of sending an ordinary package?** The connector compares real-time rates, creates shipments, and buys or refunds labels. Address validation, address standardization, and package tracking are covered as well.

**Are the orders international or numerous?** Customs handling for international orders is included. Batch shipments, manifest generation, and pickup scheduling are also among the connector's functions.

**Do you want a check before something changes?** Read and write operations sit in different tools, so a state-changing action can require approval. The two execute tools among the connector's four are `shippo_read_execute_tool` and `shippo_write_execute_tool`. The other two are `shippo_list_tools` and `shippo_describe_tool`.

**How is access granted?** One sign-in with Shippo over OAuth connects the user. The connector's actions then run against that user's Shippo account.